Three filter styles exist in the grocery app that Devon designs for, and every discussion about which to keep ends in a clash of preferences. He wishes the numbers for each screen sat next to the designs.

In a pattern consistency audit in Claude Cowork, Claude finds each existing surface that uses a similar pattern and recommends one to reuse. The Amplitude connector adds the numbers: it lets Claude pull engagement and conversion for each surface, so the reuse recommendation is grounded in data. Devon connects Amplitude alongside the Figma and GitHub connectors and asks in his prompt how each surface performed. Amplitude is optional for this audit, so a team that doesn't use it can still run one and ask for "engagement or conversion if we have it."